**One credential for everything: can a single key read both account-level events and per-organization copies in the Compliance API Activity Feed?**

No single key returns both. Account-level activities belong to a member's account and have a `null` `organization_id`. Copies are the extra records the feed makes so that a linked organization can see sign-ins, sign-outs, and some setting changes stored for the parent.

| Key | Account-level activities | Copies |
| --- | --- | --- |
| Parent organization key | Returned | Never returned |
| Key for one linked organization | Not returned | That organization's copies |

A job that needs `trusted_device_enrolled` or `account_deleted` therefore uses the parent key. A job limited to one linked organization sees copied sign-ins and sign-outs in place of the account-level records.